**Can I keep an app out of just one Claude chat? Don't want to disconnect it completely.**

Yes, a connected app can be switched off for a single conversation. In that chat:

1. Click the "+" in the lower left of the chat.
2. Hover over Connectors.
3. Toggle the app off.

Claude won't use the app for that conversation. For example, if you have Instacart connected and want to talk through a dinner without Claude starting a cart, toggle Instacart off in that chat. This differs from disconnecting the app entirely, which you do under Customize > Connectors and which ends Claude's access to the app immediately.